A fishing cooperative's catch-quota calculator still declares `code_execution_20250522`, the Python-only version of Claude's code execution tool, and the contractor maintaining it is asked to move it to `claude-sonnet-5-6`. Swapping the model ID alone is a gamble, because older tool versions aren't guaranteed to stay compatible with newer models. Adopting a model on the Claude API means checking the tool versions and API support again, then preferring the newest version that the integration supports. The current ones are `code_execution_20250825`, `code_execution_20260120` and `code_execution_20260521`, and `claude-sonnet-5-6` accepts all three. Anthropic documents an upgrade to the latest tool version for integrations leaving `code_execution_20250522`, and the contractor should follow it. The newest type looks like this in the Python SDK:

```python
tools=[{"type": "code_execution_20260521", "name": "code_execution"}]
```